Each matter in the commercial-legal plugin from anthropics/claude-for-legal keeps a dated record of events that is only ever added to, with the newest entry first. The record starts with a "Matter opened" entry. That entry carries the date, states that intake was completed, gives the slug (the matter's short name) and the status of active, and leaves room for early context that matter.md does not hold, such as the inbound draft that prompted the matter. The matter-workspace skill names this append-only log `history.md`.